**Q: Our company has its own stance on naming competitors in ads. I understand the marketing-claims-review skill reads house rules from a config file instead of applying one generic policy. Right?**

Right. In Anthropic's claude-for-legal repository, the product-legal plugin's marketing-claims-review skill loads company standards from the `## Marketing claims` heading in this file:

```
~/.claude/plugins/config/claude-for-legal/product-legal/CLAUDE.md
```

Three things come from there. The first is the comparative claims policy, covering claims that name or imply a competitor, which is set to allowed with substantiation, discouraged or never. The second is the substantiation standard, meaning what is required before a claim ships. The third is a record of commonly rejected claims, so the review can learn from the company's history.